**I set `attributionProject` in Claude Code, but we run through Amazon Bedrock. Does it still report?**

*I figured the Project tag goes along whatever the provider is.*

It doesn't. `attributionProject` groups your usage under a claude.ai Project, and Claude Code sends that Project to Anthropic only when a session satisfies all four conditions:

1. You're signed in with your claude.ai account.
2. Claude Code is using the Anthropic API provider itself. An LLM gateway, a Claude apps gateway or a custom `ANTHROPIC_BASE_URL` fails this test, as does being set to use Amazon Bedrock, Claude Platform on AWS, Google Cloud's Agent Platform or Microsoft Foundry.
3. It isn't a cloud session; those follow a separate rule.
4. `CLAUDE_CODE_ATTRIBUTION_HEADER` isn't set to `0`.

Your Bedrock sessions miss the second condition, so the Project isn't sent.